**Automatic MCP tool calls in C#**

During a chat, Claude may ask for one of the tools on a Model Context Protocol (MCP) server. Something then has to run that tool on the server and return its result to Claude. The C# MCP example client gets this round trip done automatically by its Microsoft.Extensions.AI chat client (an `IChatClient`, here for `claude-haiku-5-5`). The builder step that turns it on is `UseFunctionInvocation()`.

```csharp
// builder.Configuration holds the Anthropic API key
using var anthropicClient = new AnthropicClient(new() { ApiKey = builder.Configuration["ANTHROPIC_API_KEY"] })
    .AsIChatClient("claude-haiku-5-5")
    .AsBuilder()
    .UseFunctionInvocation() // automatic tool invocation
    .Build();
```